After fifteen years in Vim, Bettina's fingers leave insert mode by tapping `j` twice. In Claude Code she makes the same motion and ends up with a stray `jj` in her prompt, then reaches across the keyboard for Escape.

The Claude Code setting `vimInsertModeRemaps` solves this. It maps a two-key INSERT-mode sequence, such as `jj`, to Escape, so the habit from her editor carries over.

The scope needs attention. This key goes only in user settings, `~/.claude/settings.json`, or in managed settings that an organization deploys. It isn't a key for the project file `.claude/settings.json` or the local file `.claude/settings.local.json`. Bettina should therefore add the mapping to her user file, even if she normally keeps preferences inside a repository.